**What's the recommended way to mirror every chat in our org?**

*Experienced with the Admin side, new to the Compliance API. Is `user_ids[]` mandatory on the chat list?*

It is optional. Leave `user_ids[]` off and List chats (`GET /v1/compliance/apps/chats`) covers the whole Claude Enterprise organization, meaning every chat that your Compliance Access Key covers. No user lookup is needed beforehand.

Add `order_by=updated_at` to sort by last update time. That pairing, no user filter plus update ordering, is the recommended way both to export chats and to keep the export current. A single paginated loop catches new chats, chats that received new messages, and chats deleted in claude.ai, for all users, without your code enumerating them first.